**Q: Sonos plugin for Claude: volume works per speaker as well as per group, correct?**

Correct. The Sonos listing in the Claude marketplace states that the plugin can set volume and mute on a speaker or on a group, so a single speaker and a set of grouped rooms are both valid targets.

Four volume tools are listed, and they come in two pairs. The player pair is `adjust_player_volume` and `get_player_volume`. The group pair is `adjust_group_volume` and `get_group_volume`. Going by their names, the `adjust_` tools change the volume and the `get_` tools read it, with "player" corresponding to an individual speaker.